The help desk at a state archives office keeps a shared list of people who say that Claude rejected their sign-in. Greg, the help desk lead, forwards it every afternoon to Nadia, the tenant administrator for their Claude for Government deployment.

Nadia can see this kind of problem in the tenant admin portal itself. On the Readiness page, at **Settings > Readiness**, the check **Review sign-in failures** is unfinished when people tried to sign in and were turned away. The tenant administrator is the one who clears it, under **Unplaced users**.

She goes to **Unplaced users** to deal with the failures. Since Readiness also has checks on domains, routing rules and the identity provider's email attribute, she reads any of those that are unfinished while she is on the page.